`end_turn` and `tool_use` are the two stop reasons that permit an application to act on a schema-bound response from Claude Opus 5.6. With structured outputs, `end_turn` is the only value at which the JSON output should be used. With strict tool use, `tool_use` is the only value at which the tool calls should be run. The check on the stop reason comes before any other handling of the Messages API response.